**Can our billing person be made admin of a workspace?**

*She has the organization billing role on Claude Platform and now also runs a project. I heard roles are frozen for billing members and admins, so must I change her organization role first?*

For this particular change, no. Upgrading a billing member to the Workspace Admin role is the single exception to the freeze, so you can do it while she keeps her billing role.

What you heard is right otherwise. As long as someone holds the organization admin or billing role, their workspace role cannot be changed and they cannot be removed from workspaces. Any other adjustment to their workspace access has to start with changing their organization role.